# Keeping Agent State in a Plugin Settings File

The plugin-settings skill, part of the plugin-dev plugin in the anthropics/claude-plugins-official repository, documents how Claude Code plugins store per-project configuration in `.claude/plugin-name.local.md`. Such a file opens with YAML frontmatter, a block of structured fields between two `---` lines, and continues with a markdown body. One use that the skill describes, "Agent State Management", gives the file over to the state and configuration of an agent.

Its sample `.claude/multi-agent-swarm.local.md` reads:

```markdown
---
agent_name: auth-agent
task_number: 3.5
pr_number: 1234
coordinator_session: team-leader
enabled: true
dependencies: ["Task 3.4"]
---

# Task Assignment

Implement JWT authentication for the API.

**Success Criteria:**
- Authentication endpoints created
- Tests passing
- PR created and CI green
```

The frontmatter carries the structured values, and the body carries the task assignment and its success criteria. To coordinate agents, a hook script first collects the frontmatter, then pulls two fields out with `grep` and `sed` and sends a message to the coordinator through `tmux`:

```bash
FRONTMATTER=$(sed -n '/^---$/,/^---$/{ /^---$/d; p; }' "$STATE_FILE")
AGENT_NAME=$(echo "$FRONTMATTER" | grep '^agent_name:' | sed 's/agent_name: *//')
COORDINATOR=$(echo "$FRONTMATTER" | grep '^coordinator_session:' | sed 's/coordinator_session: *//')

# Send notification to coordinator
tmux send-keys -t "$COORDINATOR" "Agent $AGENT_NAME completed task" Enter
```

With `STATE_FILE` pointing at the sample, the `team-leader` session receives "Agent auth-agent completed task".

As a real-world example, the skill cites the multi-agent-swarm plugin. Its `agent-stop-notification.sh` hook checks whether the settings file exists and exits quickly when it does not. Otherwise it parses `coordinator_session`, `agent_name` and `enabled` from the frontmatter, and it notifies the coordinator if `enabled` is on. Writing `enabled: true` or `enabled: false` is therefore a quick way to activate or deactivate it.